**Sending a file to your editor, your prompt, or the clipboard**

Several file actions in Claude Desktop's Code tab start the same way. To load a file in Zed, Cursor, VS Code, or another installed editor, use **Open in**. Including the file with your next prompt takes **Attach as context**. Its folder opens with **Show in Explorer** on Windows or **Show in Finder** on macOS. For the **Filename**, **Relative path**, or **Absolute path**, go to the **Copy** submenu. All four live in the context menu you get by right-clicking a file path in the file pane, diff viewer, or chat.